**Anatomy of the `talent-scan` Command File**

Anthropic's `anthropics/claude-cookbooks` repository on GitHub holds a set of recipes for building agents with the Claude Agent SDK. One of these examples is the chief of staff agent, and among its files is a command called `talent-scan`, stored at this path:

```
claude_agent_sdk/chief_of_staff_agent/.claude/commands/talent-scan.md
```

The `.md` extension marks the file as Markdown, and its contents fall into two parts. First comes the front matter, a short block of named fields set between two lines that each consist of `---`. The prompt body follows, which is the plain-language instruction that Claude acts on. The file begins as shown here:

```markdown
---
name: talent-scan
description: Scan the talent market for specific roles and provide hiring recommendations
---

Use the recruiter subagent to perform a talent market scan for: $ARGUMENTS
```

Only two fields appear in the front matter. The `name` field identifies the command as `talent-scan`. The `description` field takes a single line and states what the command is for: scanning the talent market for specific roles and providing hiring recommendations.

The opening line of the body does two jobs. It names who performs the work, which is the recruiter subagent, a helper agent to which the task is delegated. It also marks what the work is about through `$ARGUMENTS`, a placeholder that stands for the subject of the scan. Because no particular role is written into that line, the text of the file is not tied to any one position. The rest of the body lists the topics to analyze and the hiring decisions on which to make recommendations.